# Read AI in Claude: An Overview

Read AI is an AI meeting notetaker and meeting intelligence platform. In the Claude marketplace it appears under the title "Read AI – AI Meeting Notes, Transcripts & Summaries", with the short description "Meeting notes, transcripts & action items in Claude". Its purpose there is to bring four kinds of meeting material directly into Claude: notes, transcripts, summaries and action items.

After a user connects Read AI, they can search for meetings, retrieve them and work with them inside Claude. The listing names Zoom, Microsoft Teams and Google Meet as places those meetings can come from, and it adds video conference platforms generally. No copy-paste is required, so a person who wants to work from a transcript does not have to move the text into Claude by hand.

A Read AI account is the stated requirement. The account does not have to be a paid one, because the listing says that Read AI works with free and paid plans.

On the handling of meeting data, the marketplace listing describes Read AI as "built consent-first". It explains the phrase by saying that participants are notified when meetings are captured. The listing also states that enterprise-grade privacy, security and compliance controls govern how meeting data is handled, and it cites SOC 2 Type II in parentheses alongside those controls.